**`not_available` on a marketplace has two meanings**

`not_available` as the `default_installation_preference` of an organization-owned marketplace in Claude Enterprise can be a stored setting, or just what is reported when no default was ever set. The difference shows on writes through the Plugins API. Repeating a value that is already stored changes nothing, whereas the first write to a never-set marketplace counts as a change even when the value sent is `not_available`. After that first write the marketplace always has a default: it cannot return to `null`, which matches claude.ai.